**Configuring every tool of an MCP server together**

To set whether an MCP (Model Context Protocol) server's tools are enabled, and what their `defer_loading` value is, a Claude beta Messages API request does not need a separate definition per tool. One object covers the whole server, and single tools can still be overridden where needed. That object is the MCP toolset, `BetaMCPToolset`, with the type `"mcp_toolset"`. It must name its server in `mcp_server_name`, which cannot be empty or exceed 255 characters.

```json
{
  "type": "mcp_toolset",
  "mcp_server_name": "calendar",
  "default_config": {"enabled": true, "defer_loading": true}
}
```